OAuth tokens and secrets issued by servers behind a Claude Enterprise MCP tunnel are rotated once that tunnel is compromised. The scope is each server that the tunnel routes to, and authorization servers count among them. This rotation is separate from the Owner's revocation of the tunnel's own setup tokens and connect tokens. In the report-and-investigate sequence it sits between notifying your Anthropic account team and reviewing the logs.